**A tour of a Cowork plugin's files**

The component-schemas reference in Anthropic's create-cowork-plugin skill (knowledge-work-plugins repository) assigns each part of a plugin its own location.

`README.md` belongs in every plugin. Its Overview says what the plugin does, Components lists the skills, agents, hooks and MCP servers, Setup gives any required environment variables or configuration, Usage explains how to trigger each skill, and Customization mentions `CONNECTORS.md` when there is one.

`CONNECTORS.md` is conditional. It sits at the plugin root and is written when the plugin refers to external tools by category instead of by product. The template explains `~~category` placeholders, states that plugins are tool-agnostic, and ends in a table headed Category, Placeholder, Included servers and Other options.

`.mcp.json`, also at the root, lists MCP servers under `mcpServers`. A server is stdio (a local process), SSE (remote, over server-sent events) or HTTP (remote, over streamable HTTP).

`hooks/hooks.json` maps event names to arrays of entries, each with a `matcher` and a `hooks` array. The reference's sample has two events. Under `PreToolUse`, the matcher `"Write|Edit"` leads to a prompt hook with timeout 30 that tests file writes against project coding standards. Under `SessionStart`, an empty matcher leads to the command `cat ${CLAUDE_PLUGIN_ROOT}/context/project-context.md` with timeout 10.

`skills/*/SKILL.md` is the preferred home for new work, while `commands/` is legacy. The Cowork UI now shows both as one "Skills" concept. Commands continue to function, but the reference reserves them for authors who specifically need a single file with `$ARGUMENTS`/`$1` substitution and inline bash execution.